A trader who is fluent in wallets and tokens but has never kept books dreads a summary full of ledger terms. The tres-tx-story skill in the TRES Finance plugin for Claude Code is written with that reader in mind: its tone instruction is to "Imagine explaining to someone who understands crypto but not accounting."

In practice, the skill tells Claude to avoid jargon such as "balanceFactor", "sub-transaction" and "FIFO" in the explanation it writes after the transaction diagram. The TRES data does contain a `balanceFactor` field, where `1` is an inflow and `-1` an outflow, but the explanation uses everyday words instead: "sent", "received", "paid as gas" and "swapped X for Y". The skill's sample text says, for instance, "You also paid 0.003 ETH (~$7.40) in gas fees to the Ethereum network."